**Worked example: reading effort results from Claude Opus 5.5**

Anthropic ran one prompt through the Claude API at all five effort levels, three times, on Claude Opus 5.5. Effort is the setting for how many tokens Claude spends on a response. The prompt asked whether a six-engineer team with 40 deploys a week should split its monolith into microservices, and it demanded a recommendation in under 200 words. Each cell gives the range over the three runs.

| Level | Output tokens | Thinking tokens |
| --- | --- | --- |
| `low` | 468–495 | 14–16 |
| `medium` | 540–569 | 77–97 |
| `high` | 450–578 | 19–116 |
| `xhigh` | 655–722 | 234–275 |
| `max` | 3,352–6,835 | 2,958–6,427 |

Start with the two columns side by side. Output tokens climb from under 500 at `low` to several thousand at `max`, and the thinking column climbs along with them. The visible reply held at roughly 400–480 tokens on every row, because the word limit in the prompt fixed its length. What changed between levels was the thinking.

Next, look at the jump in the last row. On Claude Opus 5.5 with this prompt, `max` produced about 5–10 times as many output tokens as `xhigh`. That expense is justified only where a gain has been measured.

Finally, notice the width of the `high` range. Its smallest thinking count, 19, falls below the smallest at `medium`, 77, so a single run can put two neighboring levels in the unexpected order.

These figures belong to one prompt on one model. A different prompt or a different Claude model gives different counts.